Stale and abandoned pull requests plague traditional review workflows, says an Anthropic customer story, and recommendations that developers can apply directly are one way to prevent them while reducing review cycles. Two other features support reviewers: clear PR (pull request) descriptions that make AI-generated code easier to understand, and checks that the code complies with what the ticket required. The story attributes all three to Qodo, whose products are integrated with Claude.